Among the MCP server settings of a self-hosted Claude Managed Agents server, `mcp.max_result_bytes` governs how much of a tool result gets stored. MCP stands for Model Context Protocol, and MCP servers supply agents with tools for other systems. Left unchanged, the self-hosted server stores up to 8 MiB of a result. Setting `mcp.max_result_bytes` lower shrinks that amount. The model might read only part of a long result in any case.